**Creating and editing ticket types for a Zoom event**

A new ticket type for a Zoom event is created by a POST to `/zoom_events/events/{eventId}/ticket_types` (`createTicketType`), and existing ones are listed by a GET on that path (`getEventTicketTypes`). To alter or remove one, target `/zoom_events/events/{eventId}/ticket_types/{ticketTypeId}` with PATCH (`updateTicketType`) or DELETE (`deleteEventTicketType`). These four calls are half of the eight operations that the Zoom plugin for Claude lists under the Zoom Events API's Ticket Types tag.